**Starting over from the archive would undo your patch**

While preparing an upgrade for a moving company's estimate bot, an engineer corrects the new Compose file. Then the script that records database names exits with an error. Their habit is to run every step again from the top.

Self-hosted Claude Managed Agents on Docker Compose needs a narrower retry here. A second extraction of the archive would erase the correction to the new `docker-compose.yml`, so skip `tar` when the failing command was `keep-names.sh` or `cp`.

First save any edits to the new `.env` and `compose.config.yaml`, because the preparation commands overwrite both each time. Do what the error message says, adding database or volume names to the old `.env` only if the message requests them. Then, in the same terminal, rerun `keep-names.sh` and `cp` alone from the old Compose directory.